A pull request in a pest-control advice app replaces the list of backup models with the single word "default". The app calls `claude-fable-5-2` through the Python SDK, and the reviewer notices that the line above still reads `betas=["server-side-fallback-2026-06-01"]`.

That pairing needs fixing. The Claude API's server-side `fallbacks` parameter (beta) re-runs a declined request on another model within the same call, and it comes in two forms. The beta value `server-side-fallback-2026-06-01` supports only the array form, such as `fallbacks=[{"model": "claude-opus-4-8"}]`. The scalar form, `fallbacks: "default"`, requires `server-side-fallback-2026-07-01`.

The author has two correct options in `client.beta.messages.create(...)`. One is to keep the array and leave the June value alone. The other is to adopt the scalar form and change the line to `betas=["server-side-fallback-2026-07-01"]`, a value that also accepts the array form. No third date works, because any other `server-side-fallback-*` value returns a 400.